**Q: Can I look up Claude preferences for just a few specific people instead of paging through our whole Enterprise organization?**

Use the `user_ids[]` query parameter on `GET /v1/compliance/organizations/{org_uuid}/user_preferences`, a beta endpoint of the Claude Compliance API. It takes an array of user IDs, at most 10 per request, and restricts the list to those users. An entry that doesn't name a current member of the organization matches nothing, so it adds no row. If you leave the parameter out, the endpoint lists every eligible member. To find the IDs in the first place, enumerate them with `GET /v1/compliance/organizations/{org_uuid}/users`.